**Our inbound deals are rarely one tidy document. There's a master agreement, an order form, a few exhibits. How does Anthropic's commercial-legal review cope with a bundle like that?**

More than one review skill can apply to the same agreement. The `/commercial-legal:review` skill, in the Commercial Counsel plugin from the claude-for-legal repository, lists three common combinations. A master services agreement (MSA) with a data processing addendum (DPA) as an exhibit goes to vendor-agreement-review, with the DPA noted. A SaaS subscription with an Order Form and a service level agreement (SLA) exhibit goes to saas-msa-review, which covers all three documents. An MSA with an Order Form that auto-renews goes to vendor-agreement-review plus the saas-msa-review overlay.